**Packaging query rows for a script that requested them**

A Claude API response asks for `query_database` in a `tool_use` block with the `id` `toolu_def456`, and its `caller` shows that Claude's code made the call. After running the query, your client writes the rows out as a JSON string and labels them with that same ID:

```json
{
  "role": "user",
  "content": [{
    "type": "tool_result",
    "tool_use_id": "toolu_def456",
    "content": "[{\"customer_id\": \"C1\", \"revenue\": 45000}]"
  }]
}
```

No other block types may join this user message. It is the `tool_result` reply of programmatic tool calling, a feature that needs code execution tool version `code_execution_20260120` or later.